**Running a long job from a Claude Managed Agents session**

A job that needs, say, twenty minutes doesn't fit in `bash` (about 5 minutes) or in a custom tool served by `EnvironmentWorker` or the session tool runner (325 seconds). Those limits stay in force in Claude Managed Agents sessions with async tools. For unlimited time, answer a custom tool from your own code without either helper, sending a `user.custom_tool_result` when the job finishes. In the Python SDK, with `call` as the `agent.custom_tool_use` event and `text` as the job's output:

```python
client.beta.sessions.events.send(session.id, events=[{
    "type": "user.custom_tool_result",
    "custom_tool_use_id": call.id,
    "content": [{"type": "text", "text": text}],
    "is_error": False,
}])
```